Retention for the Compliance API Activity Feed is 6 years. Security posture attestation activities, which record people attesting to security controls in claude.ai, are not removed from the feed when their organization is deleted. Deletion does affect access, because the deleted organization's own keys stop working at that point.